**Q: Does a Claude Managed Agents session have to finish one workflow run before a second can begin? And what is the main agent doing meanwhile?**

No queue of one applies: a session can have several workflow runs open at the same time. In Claude Managed Agents (beta), a workflow is a program an agent writes to run many agents, and the server executes it in the background as one workflow run. Because the server does that work, the agent that the session runs isn't tied up. It can carry on with other work or end its turn, and it can check on the run while it's going.